The `display_name` field on a Claude Enterprise custom role gives the role's name in the Admin API, but it makes a poor key. For roles provisioned by Anthropic, the value can differ from the label shown in claude.ai, and Anthropic might change it. Print it for people to read, and store the role's `id` for any lasting reference. This Python SDK snippet shows both fields:

```python
client = anthropic.Anthropic()

role = client.beta.organization.rbac_roles.retrieve("rbac_role_01CdEfGhIjKlMnOpQrStUv")

print(f"id: {role.id}")
print(f"display_name: {role.display_name}")
```